A "mixed" chip in a hillclimb eval report signals that a variant's rows were not all from one model: they contain more than one distinct `row.model` value. The renderer gets this information from `model`, an optional field of the hillclimb/v2 `Variant` object in `state.json`, typed as either `string` or `string[]`.